A two-person software shop handles its help requests in a ticketing tool, and the founder fears a serious complaint has been waiting since the weekend.

With Zoho Desk connected, the business-pulse skill in Anthropic's Small Business plugin adds a Customer Support section covering open tickets and escalations. Claude uses `getTickets` with `status`, `priority` and `sortBy=recentThread`, or `getTicketsMetrics`. It counts open tickets and flags by name any unresolved for more than 48 hours and any with priority High. One call detail matters: Zoho Desk's `getTickets` rejects an `include` parameter, so extra fields must be requested with `fields` instead. A ticket left unresolved since the weekend would be named in the founder's report once it passed 48 hours, as would any High-priority ticket.